A research-notes app is adding a "quick versus thorough" slider next to its model picker. The designer asks whether the slider should appear for every Claude model or be hidden for some.

The slider maps to the effort parameter, which controls thinking depth, latency, and cost. A simple rule decides its visibility: a Claude model with no default effort value does not support the parameter, so the slider should be hidden for such a model. These five models each have a default on the Claude API, which also gives the slider its starting position:

| Model | Default effort |
| :-- | :-- |
| Claude Fable 5.2 | `high` |
| Claude Opus 5.6 | `medium` |
| Claude Sonnet 5.6 | `medium` |
| Claude Sonnet 5.5 | `high` |
| Claude Haiku 5.5 | `medium` |